**Which tool-use checks for Claude Opus 5.6 apply no matter what model I'm leaving?**

Two that depend on your design are listed for every starting model in the Claude Opus 5.6 migration checklist for Messages API code.

1. **Responses with no text.** Where the model gives its answer through a tool, make your code handle a response that contains no text. Look for any place that assumes text is always there.
2. **The tool loop.** An integration that uses both server tools and client tools should have its tool loop checked.

Other tool items depend on where you start. Replacing forced tool use with `auto`, for example, is listed for Claude Opus 5, 4.8, 4.7, 4.6, 4.5 and 4.1 and for Claude Sonnet 5.